**Q: Can a Claude Approvals rule be stricter only for PRs into release branches, or only when the repo is public?**

A: Both are available as facts in a condition in `.claude/approvals.yml`. `pr/base` holds the branch that the pull request targets, and its branch pattern goes in single quotes, as in `"pr/base = 'release/**'"`. `settings/repo_visibility` holds the repository's visibility, which is `public`, `internal`, or `private`, as in `"settings/repo_visibility = public"`.

```yaml
  - purpose: "A change into a release branch takes two people."
    paths: ["**"]
    if: "pr/base = 'release/**'"
    verdict: { claude: comments, seats: 2 }
  - purpose: "Every change takes one person."
    paths: ["**"]
    verdict: { claude: comments, seats: 1 }
```

The second rule has no `if`, so it still applies to pull requests that target other branches.